Ontra appears in the Claude marketplace as a plugin, under the tagline "Query your Ontra data directly from any AI tool". The listing presents the Ontra MCP Server, which it describes as a way for users to query their Ontra data directly from Claude and from other AI tools. According to the listing, this removes the need to switch between applications. The marketplace page offers an "Add to Claude" link for the plugin.